**How do I tell the Claude API to shut down a job that's running in my self-hosted environment?**

Use the beta Stop Work endpoint. Send a `POST` request to `/v1/environments/{environment_id}/work/{work_id}/stop`. The "job" you mean is called a work item: the unit of work that your environment worker picks up and runs in a self-hosted sandbox. The endpoint stops that work item by initiating a shutdown, which can be either graceful or forced. Graceful is the default, and the optional `force` body parameter switches it to an immediate stop. Because the endpoint is in beta, a request typically carries the header `anthropic-beta: managed-agents-2026-04-01`. A successful call returns the work item as a `BetaSelfHostedWork` object.